An engineer at a parts distributor tested semantic search on a handful of product descriptions and it worked. Her real catalog is far bigger, and for each customer query she needs the few descriptions that come closest in meaning.

Each description is stored as an embedding, a vector of numbers whose distance from another vector indicates how related two texts are. Her task is finding the K nearest embedding vectors, meaning the K stored vectors closest to the query's vector. The Claude Cookbooks guide to Voyage AI embeddings handles its six-document example with NumPy, comparing the query against every document:

```python
similarities = np.dot(doc_embds, query_embd)

retrieved_id = np.argmax(similarities)
```

Over a large corpus, the guide recommends using the capabilities built into most vector databases. For detailed coverage of RAG with embeddings, including vector databases, it points to the RAG cookbook at `third_party/Pinecone/rag_using_pinecone.ipynb`.